**The `--channels` flag in Claude Code**

`--channels` is a Claude Code command-line flag that was added in version 2.1.80 on March 19, 2026, labeled as a research preview. It allowed MCP (Model Context Protocol) servers to push messages into a running Claude Code session. Version 2.1.83 (March 25, 2026) then disabled the `AskUserQuestion` tool and the plan-mode tools whenever `--channels` is active.